A trademark attorney's firm has set things up so that tool suggestions can follow each finished task. He completes an unusual piece of research, sees no suggestion and no note about a search, and wonders whether something broke.

Silence can be the intended result of related-skills-surfacer, the skill in the legal-builder-hub plugin of Anthropic's claude-for-legal repository that suggests community-built legal skills. It tells Claude to surface a skill only when the match with the task is strong. The reasoning is stated plainly: "Weak matches are noise. Better to surface nothing than to annoy." When no registry skill matches strongly, the skill produces no output at all, and it specifically tells Claude not to announce "I found nothing." A loosely related skill in the registry is therefore left unmentioned rather than offered as a second-best option.